**A 400 after switching on request-level caching**

An application that already tags content blocks with `cache_control` may start getting 400 responses from the Claude API once a `cache_control` field is added to the request as a whole. Mixing the two styles is permitted, so the cause is more specific. Count the block-level markers: if there are 4, no breakpoint slot remains. Then look at the final block: if it carries its own marker with a different TTL (cache lifetime) from the request-level one, the request is rejected. These are the two documented 400s for using automatic caching next to explicit breakpoints.